# Counting the 15 days: a calendar exercise for the Security posture check

Two mismatches in the daily Security posture check, which compares SIEM-stored Compliance API Activity Feed attestations with the Security posture endpoint's results, involve a wait before you record a placeholder (a stand-in for the missing activity). They are decision-table rows 10 and 11. For both, you read the feed again, then store and flag the placeholder only if 15 days pass with nothing arriving. Fifteen days is the reach of the daily re-read of the feed.

Assume an organization you have been checking for months, and a run on 10 March that surfaces both.

**Control A, row 10.** The response shows an `attestation` with `attested_at` on 3 March, and every stored activity for the control is older than that. Re-read the feed from your newest stored activity for Control A. Had you stored none, the re-read would start at `attested_at`, inclusive. The wait is measured from `attested_at`, so it ends on 18 March, even though you noticed the gap a week after it began.

**Control B, row 11.** The `status` is `failed`, `current_value` is `null`, and the store has no attestation as `control_failed`. The 10 March run is the first to show that `status`, and the wait is measured from that run, so it ends on 25 March.

If nothing arrives for Control B, its placeholder suppresses further flags for the control while unresolved, as row 9 and row 15 placeholders also do. It resolves when a newer activity arrives, when the attestation shows, or when two runs in a row fit another row.

Had 10 March been your first run for the organization, neither wait would apply: both placeholders would be stored at once, with no review.